The engineering update template in the stakeholder-update skill, which belongs to Anthropic's Product Management plugin, has five parts. Shipped lists features or fixes with a link to the PR or ticket. In progress gives each item's owner, expected completion and any blockers. Decisions covers those made, with rationale and an ADR link if one exists, and those needed, with context, options and a recommendation. Priority changes says what changed and why, and Coming up lists the next items.